**We're moving from the Claude API to a cloud provider. Do fallback credit tokens work the same way there?**

It depends on the provider. A fallback credit token (beta) lets you retry a refused Claude request on another model without paying to cache the conversation twice. On Microsoft Foundry, the token is bound to the organization and workspace, just as on the Claude API. Amazon Bedrock and Claude Models on Google Cloud (Google managed) have no workspaces, so the token is bound to your caller identity instead. On those two platforms it redeems only with the unchanged request rather than a continued response, and only on the platform that issued it: a Bedrock token can't be redeemed on Google Cloud, or the reverse.